Write access to the repository is the first condition for an approval to count on an agent-authored pull request, and it is confirmed user by user with GitHub's collaborators permission API. Logins configured as agents, and excluded bots, are always left out of the tally. Among the people who qualify, the count includes each login's most recent `APPROVED` review and `/approve <head-sha>` comments that name the current head. These are the counting rules of Agent Approval Check, which is published in anthropics/claude-code-action.